Listing the Claude Enterprise members who have used, say, 80 percent or more of their spend limit is a calculation for your own code. Fetch the effective limits, keep the members with a cap above zero, and work out the share of the cap each has spent. Anyone at or over the chosen threshold gets flagged. The share is `period_to_date_spend / amount`, using two fields from the Spend Limits API's effective limit rows, and that API cannot filter on the ratio for you.